`eslint-plugin-react-x` and `eslint-plugin-react-dom` are ESLint plugins that can be installed for React-specific lint rules, according to the React + TypeScript + Vite template README in the archived Anthropic repository anthropics/riv2025-long-horizon-coding-agent-demo. In `eslint.config.js` they are imported as `reactX` and `reactDom`, and one config from each is added to `extends`:

```js
// eslint.config.js
import reactX from 'eslint-plugin-react-x'
import reactDom from 'eslint-plugin-react-dom'

export default tseslint.config([
  globalIgnores(['dist']),
  {
    files: ['**/*.{ts,tsx}'],
    extends: [
      // Other configs...
      // Enable lint rules for React
      reactX.configs['recommended-typescript'],
      // Enable lint rules for React DOM
      reactDom.configs.recommended,
    ],
    languageOptions: {
      parserOptions: {
        project: ['./tsconfig.node.json', './tsconfig.app.json'],
        tsconfigRootDir: import.meta.dirname,
      },
      // other options...
    },
  },
])
```